Which agent version sits underneath a customized session? In Claude Managed Agents (beta), it is the latest one unless the request picks another. A developer who wants per-session changes applied to a particular version adds the optional `version` field next to `id` in the `agent_with_overrides` object. Either way the link to the origin survives: although the returned `agent` object shows the changed configuration, its `id` and `version` continue to identify the agent and version that the changes were applied to.